**Q: I copied a prompt example into my Python MCP server and `base` isn't defined. Where does `base.UserMessage` come from?**

You're missing an import. Prompts in a Python Model Context Protocol (MCP) server, which are the pre-written instruction templates that the server offers to clients, return messages, and the message types live in the `base` module. Add this line to your server file:

```python
from mcp.server.fastmcp.prompts import base
```

That import gives you both names that a typical prompt function uses. `base.Message` appears in the return annotation, `list[base.Message]`, and `base.UserMessage` wraps your prompt text as a user message:

```python
return [
    base.UserMessage(prompt)
]
```

Here `prompt` is the string of instructions that your function built for Claude.